Hundreds of small code changes pile up weekly at a company selling point-of-sale software to bakeries. The developer must pick one model for the agent, plans to leave its settings untouched, and worries that a cheaper model might run out of room mid-patch.

Anthropic's internal agentic-coding benchmark, 370 repository tasks graded by the repositories' own tests, compared two candidates alone, with no second model advising. Each ran at its default effort, the level that trades cost for intelligence. Claude Sonnet 5.5 at `high` scored 77.8% for $0.33 USD per attempt, with one attempt per task. Claude Opus 5.5 at `medium` scored 86.6% for $0.84 USD, with five attempts per task.

Claude Sonnet 5.5 therefore trailed by about 9 points at about two fifths of the cost. The runs used a 128,000-token output cap, which cut off none of Claude Sonnet 5.5's attempts.